While setting up automatic actions in Claude Code, a hobbyist game developer named Theo wants to spell out which tools are permitted: editing files, writing files, running his npm tests and making git commits.

The claude-automation-recommender skill, part of the claude-code-setup plugin, covers this in its tip on permissions for hooks, hooks being automatic actions on tool events. Allowed tools are configured in `.claude/settings.json`, in a list named `allow` inside a `permissions` object. The skill's example matches what Theo needs:

```json
{
  "permissions": {
    "allow": ["Edit", "Write", "Bash(npm test:*)", "Bash(git commit:*)"]
  }
}
```

The list has four entries. `Edit` and `Write` are named directly, while the two `Bash` entries cover `npm test` and `git commit`. This is the same file the skill gives as the location for hooks themselves.